An airline's IT team already has a Claude spending query narrowed to one group of staff. A developer adds a daily split by project and receives a `400` error from this request:

```text
group_by[]=claude_project_id&time_bucket_width=1d&rbac_group_ids[]=...
```

It breaks two rules of the Usage and Cost Analytics API for requests that group by project or project tag (beta, header `analytics-usage-cost-2026-08-24`).

First, `ending_at`, the end of the report's range, is missing. It is required when such a request sets `time_bucket_width` or groups by another dimension, such as `model`. Second, the request filters with `rbac_group_ids[]`. A request that groups by project or project tag can't use that filter, and it can't also group by `rbac_group_id`.

She adds `ending_at`, removes `rbac_group_ids[]`, and leaves the staff group view as its own query without project grouping.